**Questions and Answers on the Legal Plugin's Compliance-Check Skill**

These answers describe the compliance-check skill in Anthropic's Legal Productivity Plugin, which assists with legal workflows but does not provide legal advice.

*Must every data subject request be fulfilled as asked?*
No. Before acting on an individual's request about their personal data, the skill says to check for exemptions. Those common across regulations are legal claims defense or establishment, legal retention obligations, public interest or official authority, archiving in the public interest or scientific/historical research, and, for erasure requests, freedom of expression and information.

*Can data under a litigation hold be deleted?*
It cannot, according to the skill. This is one of three organization-specific considerations. The second is regulatory retention, since categories such as financial and employment records may have mandatory retention periods. The third is third-party rights, because fulfilling a request might adversely affect other people's rights.

*Which regulatory news should reach senior counsel or leadership?*
The skill gives five triggers: a regulator's inquiry or investigation involving the organization; a challenge to or invalidation of a data transfer mechanism the organization relies on; an approaching compliance deadline that requires organizational changes; an enforcement action in the organization's sector that signals heightened scrutiny; and a new regulation or guidance that directly affects core business activities.

*What makes a good description for the `/compliance-check` command?*
It is specific, so "We want to email all our users" beats "marketing campaign." It states the geography, because requirements differ by jurisdiction. It also says what personal data is involved, which drives most compliance requirements.